One Secret or two? For an MCP tunnel installed through Helm on Claude Platform, where the feature is in research preview, the count follows from whether programmatic access was used during setup. If it was, the setup component generated one Secret and named it after the release, so a release called `mcp-tunnel` yields a Secret called `mcp-tunnel`. If it was not, the operator made a pair manually, and those two are `mcp-tunnel-token` and `mcp-tunnel-cert`.